**Q: I turned on Claude Code's sandbox in my own settings on a Mac, but it doesn't seem active. I also copied some sandbox paths from my Windows PC. Where should I look?**

Start with `claude doctor`. Claude Code 2.1.353 (December 18, 2026) added two warnings to it on macOS and Linux that match your situation. One flags Windows-style sandbox paths in your own settings, which would catch the paths that you copied over. The other appears when a managed `sandbox.enabled: false` turns off your own sandbox setting. If you see the second warning, the managed value is what switched your sandbox off, even though your settings turn it on.